**Which address Anthropic checks**

The public IP address of a covered request is what Anthropic looks at when deciding whether a Claude organization permits it. Anthropic compares that address with a set of IP ranges that applies organization-wide and turns away requests from addresses that aren't allowed. Admins or owners enter the ranges in settings, and teams that prefer to update them from their own systems can use the Admin API. This set of ranges is the organization's IP allowlist, available in beta.